**Reading what the user typed after a mod's slash command in Claude Code**

When someone enters `/standup 3` in Claude Code, the mod that registered `/standup` needs the `3`. When they enter `/standup` alone, it needs to detect that no argument came. Both cases are covered by one field on the event object `e` passed to the `command.run` hook: `e.args`, which carries the text following the command name and is an empty string when there is none. An optional argument gets its default with an expression like `e.args || '1'` in JavaScript:

```javascript
on('command.run', { command: 'standup' }, async ($, e) => {
  const days = e.args || '1'
  return { text: 'Summary for the last ' + days + ' day(s): ...' }
})
```